**Q: Claude Code on Amazon Bedrock, with `AWS_ENDPOINT_URL` pointing at a non-Bedrock host. Do I list `"customEndpoint"` in `allowedProviders`?**

Such a session stays under `"bedrock"` and doesn't become `"customEndpoint"`. What it needs is a pin, meaning the variable's value set in a managed `env` block. Under Claude Code's managed `allowedProviders` setting (v2.1.285 or later), this applies to three AWS SDK variables: `AWS_ENDPOINT_URL`, `AWS_ENDPOINT_URL_BEDROCK`, and `AWS_ENDPOINT_URL_BEDROCK_RUNTIME`. The pin is required when they point outside Bedrock's own service, and Claude Code admits the session only if its value is the same as the pinned one. The `"bedrock"` entry already covers Bedrock's own service, including its regional, FIPS, and private endpoints.